**A guided tour of "Blocked by a spend limit" in Claude Enterprise**

At the top of Organization settings > Usage, Claude Enterprise admins find a section named "Blocked by a spend limit." It shows how often members reach their spend limits, the maximum amounts set for a user or for the organization. The section is built for usage-based Enterprise plans. An organization without usage-based seats sees only how many members are blocked or near their limit right now.

Three metrics come first:

- **Blocked right now** is the number of users currently locked out because they reached a spend limit. Clicking it reveals who they are.
- **Near their limit** is the number of users approaching their spend limit.
- **Member-days lost this month** is the total days of blocked usage across the organization this month, compared to the same day last month.

Beneath the metrics, a chart plots time at limit per active seat for the current month. It covers all members and also power users, defined as the top 10% by spend. Prior months appear for comparison, along with a forecast of where this month is headed. The chart also calls out the group or limit type responsible for the most time at limit, which shows where limits work as intended and where the most engaged users may need more headroom.

The live count and the time-based figures can disagree for one reason worth knowing. An extra-usage spend limit of $0 switches extra usage off completely for that user. The user may be included in "Blocked right now," yet the member-days total and the chart leave them out, because both include only members with a limit above $0 who reached it.